**Decision guide: what scope of AI agent to build next**

An organization choosing the scope of its next agent project can compare its plans with survey results in the 2026 State of AI Agents Report on claude.com. Respondents picked the option that best described their plans for building AI agents over the next year.

- **Repetitive single-step tasks.** Data entry and basic customer queries are the report's examples. This option was chosen by 16%.
- **Multi-step processes inside one department.** This was the most common answer, at 39%.
- **Cross-functional projects.** Agents spanning several teams or departments were planned by 29% overall and by 38% of enterprises.
- **Autonomous agents for strategic initiatives.** These require minimal human oversight, and 13% selected them.
- **No agents.** Only 3% did not plan to build or implement any.

The three middle options add up to the report's headline figure: 81% of organizations planned to go beyond simple task automation to more complex AI projects in 2026. Enterprises led at 87%.

For teams leaning toward complex work, the report names three candidate use cases that it considers high-leverage. One is customer intelligence that feeds sales strategy. Another is contract lifecycle management linking legal through procurement. The third is a strategic planning agent that draws together inputs from finance, operations and product teams.

Any choice can be weighed against the obstacles that respondents most often said they had met or expected in deploying agents: integration with existing systems (46%), implementation cost (43%), and data access or quality (42%).